**The "connector_scope_not_granted" error type**

"connector_scope_not_granted" is one value of `error_type` on the `mcp_server_managed_auth_token_exchanged` activity in the Claude Compliance API feed (`GET /v1/compliance/activities`). It means the organization's role configuration grants no scopes on this connector, that is, on the MCP server the user tried to reach through enterprise managed authorization (auto-connect). The refusal happens before a token exchange is attempted. Requests refused that early are normally not reported by this activity, and this value is one of two exceptions, the other being "identity_assertion_refused".

```json
{
  "type": "mcp_server_managed_auth_token_exchanged",
  "outcome": "failure",
  "error_type": "connector_scope_not_granted"
}
```